**Getting evidence before committing to a new Claude model**

Side-by-side runs reveal whether a model change pays off on Claude Managed Agents (beta). The same typical tasks go to two agents, and the comparison covers three things: latency, cost and the results themselves. One agent is the original. The other carries everything you intend to ship, meaning the new model, the selected settings and advisor, and drafted revisions to the system prompt, skills and messages. That second agent is a copy of the first.